# Design note: collecting every page of spend limit increase requests

**Goal.** A Python script gathers all results from the Claude API's List Spend Limit Increase Requests endpoint. The endpoint belongs to the beta organization group and is reached with `GET /v1/organizations/spend_limit_increase_requests`.

**Response envelope.** Each response has just two fields at the top level. The script appends `data`, the array of `BetaSpendLimitIncreaseRequest` objects, to its results, and it uses `next_page`, a string or null, to decide whether to continue.

**Pagination.** The endpoint pages with a cursor, a token that the server issues to mark a position in the list. The first call omits the optional `page` parameter, and each later call sets `page` to the `next_page` value from the previous response. Since the cursor is opaque, the script never parses or edits it.

**Headers.** The script mirrors the documented curl call by sending `Authorization: Bearer` with the key from `ANTHROPIC_API_KEY` and `anthropic-version: 2026-10-21`. The version header is optional on this endpoint.

```python
import os
import requests

URL = "https://api.anthropic.com/v1/organizations/spend_limit_increase_requests"
HEADERS = {
    "anthropic-version": "2026-10-21",
    "Authorization": f"Bearer {os.environ['ANTHROPIC_API_KEY']}",
}

def list_all():
    items, params = [], {}
    while True:
        response = requests.get(URL, headers=HEADERS, params=params)
        response.raise_for_status()
        body = response.json()
        items.extend(body["data"])
        if body["next_page"] is None:
            return items
        params["page"] = body["next_page"]
```

**Ordering.** The endpoint lists requests most recent first, so appending pages in the order received leaves the newest request at the start of `items`. A report that needs the oldest request first can reverse the list after the loop ends.